**The indication field**

`indication` is the `project.json` field in Anthropic's Clinical Trial Forecast skill that describes the condition under study. It holds `name`, `aliases`, `reference_population` (the population the trial enrolls, in a line) and `key_endpoint`. Inside `key_endpoint` are a `label`, a `description` of the efficacy measure on which the trial and its precedents are judged, `keywords` (5-10 words or phrases that find the endpoint in registry outcome text) and `typical_timepoint_weeks`, which is a number or null.